**Q:** I was browsing Anthropic's claude-plugins-official repo and saw that the math-olympiad plugin does something after a proof is already verified. What's left to do at that point?

**A:** It runs a "presentation pass," described in the plugin's reference file presentation_prompts.md. Once a proof has been verified correct, it goes to a fresh agent that had no part in finding it, and that agent looks for the cleanest way to state the argument. The file's reasoning is that the discoverer "is too attached to the scaffolding," meaning the machinery it built on the way to the solution. An agent that didn't work through the discovery has no such attachment. According to the plugin's README, this pass produces clean LaTeX/PDF after verification passes.